**Getting parseable output from Claude Code**

A script that calls Claude Code with `claude -p` may want one object to parse, or it may want to see events while the run is still underway. For one result object, pass `--output-format json`. For a live stream of events, pass `--output-format stream-json` and include `--verbose` along with it:

```bash
claude -p "prompt" --output-format stream-json --verbose
```